# Decision guide: choosing a prompt cache TTL control in Claude Code and the Claude Agent SDK

The prompt cache TTL sets how long cached prompt content remains reusable. Claude Code sorts requests into two buckets with separate TTLs. The main conversation bucket holds your own turns and the helpers that Claude Code runs inline with them. The second bucket holds requests made outside that conversation, such as subagents.

**You want one hour everywhere.** Set the `ENABLE_PROMPT_CACHING_1H` environment variable in the shell, in the container or through `options.env`. It requests the 1-hour TTL for all requests in both buckets. Because 1-hour writes are billed above 5-minute writes, the choice suits workloads that gain additional cache reads from it.

**You want a different TTL per bucket.** Use the bucket controls. Each accepts `5m` or `1h`, and each overrides `ENABLE_PROMPT_CACHING_1H`.

| Bucket | Environment variable | Setting |
|---|---|---|
| Main conversation | `CLAUDE_CODE_PROMPT_CACHE_TTL` | `promptCacheTtl` |
| Everything else | `CLAUDE_CODE_SUBAGENT_PROMPT_CACHE_TTL` | `subagentPromptCacheTtl` |

**You are on a Claude subscription and within the plan's included usage.** Nothing needs to be set for your own turns. They already receive the 1-hour TTL, as do some of the helper requests that Claude Code makes beside them.

**You are on a Claude subscription and expect to draw on usage credits.** Claude Code lowers those turns to the 5-minute TTL once usage credits are in use. Set `promptCacheTtl` to `1h` to hold the main conversation at one hour during that time.